`compaction_unavailable` and `resumption_token_check_unavailable` are the two error codes that the Claude API's beta Create a Message endpoint, `POST /v1/messages`, pairs with HTTP status 529. The response body carries the code in `error.details.error_code`. For a streaming call, the status holds when the request is rejected before the stream starts; once streaming is under way the response is already 200, and a later error has no status of its own.